The CRM pull in the pre-meeting skill of Claude for Financial Advisors gathers four groups of information from the household record. The first is notes and insight-type fields, meaning freeform notes and comments. The second is household members and key dates: birthdays, RMD (required minimum distribution) age, Medicare eligibility at 65 and Social Security decision points. The third is open tasks and action items from the structured task list. The fourth is service history, which covers recent requests, complaints and referrals given.